The Version Drift page is a troubleshooting document in the Electron Meeting SDK skill of the partner-built Zoom plugin, which is kept in the GitHub repository anthropics/knowledge-work-plugins. Its opening warning is that Electron integrations of the Zoom Meeting SDK are sensitive to dependency drift, meaning changes over time in the components that the integration depends on. After that warning, the page lists four drift vectors, which are sources of such change, and a four-step control strategy.